For a live auction caption feed, a late answer from Claude is worthless: the lot has already sold. The developer wants a failed request to fail at once, yet the end-of-day recap in the same Python program should try harder than usual.

The retry count in the Anthropic Python SDK is the `max_retries` setting. It can be placed on the client or applied to one call through `with_options()`, and `max_retries=0` disables retries:

```python
import anthropic

client = anthropic.Anthropic(max_retries=0)  # captions: no retries

client.with_options(max_retries=5).messages.create(
    model="claude-opus-5-6",
    max_tokens=1024,
    messages=[{"role": "user", "content": "Write the end-of-day recap: ..."}],
)
```

The recap gets five retries, and the client stays at zero for captions because `with_options()` does not mutate it. Left unset, the count is 2, covering connection errors and 408, 409, 429 and >=500 responses from the Claude API.